`BetaManagedAgentsAgentMessageEvent`, in package `anthropic` of the Go SDK (beta namespace), is the streamed event that holds what the agent writes during a Claude Managed Agents session. Its `Content` field is a list of blocks, and each block's `Text` is the string to output. Match the type in a switch on `AsAny()` and range over the blocks.

```go
switch event := stream.Current().AsAny().(type) {
case anthropic.BetaManagedAgentsAgentMessageEvent:
    for _, block := range event.Content {
        fmt.Print(block.Text)
    }
}
```